Two teams at a film post-production house each run an internal tool server that editors want to use from claude.ai. The render team lives on Kubernetes. The sound team has one Linux box in a rack and no wish to build a cluster just for this.

Both can use a Claude Enterprise MCP tunnel, which adds a private Model Context Protocol (MCP) server to claude.ai as a custom connector. The tunnel stack, a few containers from Anthropic's published images, has two deployment options:

- **Helm** deploys it on Kubernetes, which suits the render team.
- **Docker Compose** deploys it on a Linux host, which suits the sound team.

Whichever path a team takes, the setup includes testing a tool call, and that test is made from Claude. The organization needs the Enterprise plan and tunnel access from its Anthropic account team first.